A folder scope in Claude Security limits scanning to part of a repository. It is the recommended setup for a large repository or monorepo: set a folder scope on the repository instead of scanning all of it, and exclude folders you don't need covered. Narrowing the scan doesn't cut Claude off from the remaining code, because it can still pull context from the rest of the codebase as needed. Claude Security is in beta for Enterprise plans.